An analyst who follows education companies is updating her notes on a maker of AI reading tutors. She knows what the product does already and wants to record what the company said it intended to do next.

At the time of Anthropic's case study, Amira Learning planned to continue enhancing its technology, the reading tutor Amira, with Claude's capabilities. The particular plan was to train the large language model (LLM) to exercise more Science of Reading expertise. Ran Liu, Chief AI Scientist at Amira, said, "Developing a Claude model with deep science of reading expertise would be transformative," and noted that this could significantly enhance multiple aspects of the product. The analyst should file this as a stated plan and hope, since the case study does not present it as finished work.